**`paused_reason.error.error`**

`paused_reason.error.error` holds the failed run's error in the `anthropic_beta_deployment` data source of the Anthropic Terraform provider. It is nested in `paused_reason`, the read-only attribute that says why a Claude Managed Agents deployment is paused. The attribute has 14 error variants, listed here in alphabetical order.

```text
agent_archived_error
environment_archived_error
environment_not_found_error
file_not_found_error
mcp_egress_blocked_error
memory_store_archived_error
organization_disabled_error
self_hosted_resources_unsupported_error
session_resource_not_found_error
skill_not_found_error
unknown_error
vault_archived_error
vault_not_found_error
workspace_archived_error
```